**Q: Our bug reports land in Slack. To get Claude working on a fix, I have to copy the whole thread into Claude Code myself, right?**

No, you can hand the task off from the thread itself with Claude Tag, the Slack version of Claude. Tag Claude in the bug report, and it can spin up a session of Claude Code, the agentic coding tool, using the surrounding context from Slack. The same handoff works from a feature discussion: once the team has talked through what to build, tagging Claude there can start the Claude Code session with that discussion as its context.